Customer administrators kept pasting long URLs into Hana's CRM settings page and getting them wrong, so she built a flow that lets them click one button in Claude instead. This is express admin setup for Enterprise Managed Auth, on Claude Team and Enterprise plans: the administrator clicks **Connect**, and Claude sends the issuer of identity assertions to the connector's setup endpoint.

Hana checks three things before launch. First, an administrator gets a passing **Test connection** result with each kind of issuer, identity provider-issued and Claude-issued. Second, every redirect back to Claude carries `iss` as her authorization server's metadata advertises. Third, running the setup again with a different issuer replaces the workspace's current issuers. After that she moves on to the requests her server has to refuse.